**How a computer's managed settings fare after sign-in to the Enterprise Admin Console**

An organization can configure Claude Code in the terminal from the Enterprise Admin Console and also keep managed settings on each developer's computer. While a developer is signed in, Claude Code 2.1.337 and later sort the computer's settings into groups. Four of them are covered here.

*Settings that persist.* Cloud credentials, proxy variables in `env`, model names, hooks, required versions, managed MCP servers, plugins, the default permission mode, `agent`, and `skillOverrides` all stay in force. A default permission mode of `bypassPermissions` stays too, unless the admin turns on **Disable bypass permissions mode** in the console.

*Settings that the connection replaces.* The connection is the inference provider configured on the console's **Connection** page. It overrides six `env` values: the cloud provider, region, project, resource, provider base URL, and custom request headers. A **Model list** in the console takes the place of `availableModels`.

*Settings that yield to the console.* The computer's `statusLine`, `claudeMd`, and `allowedMcpServers` apply until the admin sets them in the console. Setting `allowedMcpServers` there, in the console's JSON or with **Allowed plugin MCP servers**, has a side effect: the computer's allow rules for MCP tools, resources, and skills stop applying as well.

*Settings that stop.* `companyAnnouncements` no longer applies, and neither does `autoMemoryEnabled` when its value is `false`. An admin can enter both in the console. Added directories, `claudeMdExcludes`, and display preferences also stop, but the console has no way to set them, so each developer's own settings decide.

Versions before 2.1.337 drop more at sign-in, including the default permission mode, `agent`, `skillOverrides`, and `statusLine`.